**Q: I assumed the email digest from the Small Business plugin's inbox-manager skill lists things in the order they arrived, like a normal inbox. Is that right?**

No. The inbox-manager skill in Anthropic's Small Business plugin tells Claude that needs-you items always go first, because "Chronological order buries the item that matters." The "Needs you" section holds the emails that require the business owner, and it ranks them by consequence. Each item gives the ask in one line and says what happens if it waits.

The skill's made-up example digest, for a company called Okonkwo Mechanical, ranks this item first:

```
1. Bexar County — mechanical license renewal, USD 340, expires Friday.
   Needs your signature. Missing it stops three active jobs.
```

The ask is a signature, and the cost of waiting is three stopped jobs.